**Q: First day with Claude Platform on AWS. I saw a Python sample where the client takes no arguments at all. How does it know where to send things?**

It reads them from environment variables: `AWS_REGION` gives the region and `ANTHROPIC_AWS_WORKSPACE_ID` gives the workspace. With both set and your credentials in place, this Python code is a complete request:

```python
from anthropic import AnthropicAWS

client = AnthropicAWS()

message = client.messages.create(
    model="claude-opus-5-6",
    max_tokens=1024,
    messages=[{"role": "user", "content": "Hello!"}],
)
print(message)
```

The `AnthropicAWS` client is in beta. One check comes before running this if your organization has a Zero Data Retention (ZDR) arrangement: confirm that it applies to Claude Opus 5.6. That model requires 30-day data retention unless your organization qualifies to use it under ZDR.